**Q: I've got a Claude workspace linked to a customer, and their key for Enterprise Frontier Safeguards isn't attached yet. A quick smoke-test request can't hurt, right?**

Hold off on it. If the customer uses a key, send nothing through that workspace until the key is attached, and that rule explicitly covers test requests.

In Enterprise Frontier Safeguards (EFS), a linked workspace is one that is tied to a single customer's user profile. You can attach the customer's key with the Claude Admin API, either in the request that attaches their bucket or in a later request. Run your smoke test only after that attachment is done.